**A .NET library I depend on accepts only an `IChatClient`. I figured I'd have to write an adapter class around Anthropic's client. Has someone done that already?**

Anthropic has, and it ships in the official `Anthropic` package. The Anthropic C# SDK provides an implementation of `IChatClient`, the interface defined in the `Microsoft.Extensions.AI.Abstractions` library. Because of that, `AnthropicClient` can be used with other libraries that integrate with these core abstractions, and so can `Anthropic.Services.IBetaService`. One example is the MCP C# SDK (`ModelContextProtocol`), whose tools work directly with an `AnthropicClient` exposed this way.

The entry point is `AsIChatClient`, which takes a model name, as in `client.AsIChatClient("claude-opus-5-6")`. No handwritten adapter is required to call the Claude API through that interface.